In a Claude Desktop Code session, `WebFetch` allow rules can come from the administrator's host allowlist without being written separately. Hosts on the list get a matching rule, except entries that open a host to Web Fetch alone. Other hosts are not blocked by these rules, so they should not be treated as a deny list. The key behind them is `allowedEgressHosts`, the same one that sets the hosts for the shell-command network sandbox.